The assistant reply in Anthropic's market-intelligence example shows what constraining with examples produced. Claude returned two `<competitor>` blocks, one for AcmeGiant and one for AcmeDataCo, and nothing else. No introductory text preceded the first tag. Both blocks repeated the tags of the prompt's sample in the sample's order: `<name>`, `<overview>`, `<swot>` and `<strategy>`. Inside `<swot>`, each of the four categories (strengths, weaknesses, opportunities and threats) held three bullets for both companies.